**Q: We have an employee saying she was passed over because of discrimination. What opening showing does the claim-chart skill in claude-for-legal have me map for a Title VII claim like that?**

The matching template is Title VII disparate treatment. The claim-chart skill's element templates in Anthropic's claude-for-legal repository base it on *McDonnell Douglas Corp. v. Green*, 411 U.S. 792 (1973), and list four prima facie elements, the plaintiff's initial showing: membership in a protected class, qualification for the position, an adverse employment action, and circumstances giving rise to an inference of discrimination. For that last element the template names two frequent forms: similarly situated employees outside the protected class were treated more favorably, or the position was filled by someone outside the class. Confirm these baseline elements against your jurisdiction's controlling authority before mapping.